**Screen reader support in the Claude Code VS Code panel**

Claude Code 2.1.333 improved screen reader support across the panel of its VS Code extension. The parts of the interface covered were permission cards, session lists, attachments, plugins, the agent map, dialogs and menus. After the change, these elements have names, headings and announcements for a screen reader to use.